**Q: Is there a flag in the Claude Enterprise Analytics API response that tells me whether a chat uses the old or the new session definition?**

No. When the new rule for counting sessions in Chat and Cowork unified was announced on November 20, 2026, the API did not show which rule a given chat follows. You also can't infer it reliably from the date. The change was set to reach chats gradually, and existing chats could switch later than newly created ones. Until the change reached a chat, that chat kept the previous rule, under which it counted as a session after moving into a Cowork cloud session. Activity from before the switch was not recounted, so results from the rollout period can mix both definitions.